A father setting up a pocket computer with his ten-year-old sees the installation finish and wonders how they start the apps and how they could make the pixel pet that she has been asking for. They used the `/maker-setup` command of the cwc-makers plugin, from the anthropics/claude-plugins-official repository, on their Cardputer-Adv, and its third step covers this moment. When onboarding is done, the command tells Claude to explain how to launch Claude Buddy, one of the apps that was just installed, and to ask what the user wants to build next. For iterating, it points to the `cardputer-buddy` skill. The plugin's README describes that skill as the one for iterating on apps after onboarding (push, tail, REPL), and says that Claude will write the MicroPython and push it to the device without re-flashing.